**Fifty sessions at first view, one key for teammates**

Finding an earlier session got quicker on February 18, 2026, when the number of sessions initially shown went from 10 to 50 in the resume picker of Claude Code. Moving between teammates was reduced to a single shortcut that wraps around: Shift+Down remained, and Shift+Up was dropped from that role. Both changes belong to Claude Code version 2.1.47.